A construction-estimating agent on Claude Sonnet 5.5 pulls material prices through tools during bids that span many turns. Its developer has turned on automatic summarizing and needs wording that yields a text recap, not another price lookup.

The setting is `instructions` in threshold compaction, the Messages API beta (header `compact-2026-01-12`) that condenses older context once input tokens reach a trigger. With `tools` in the request, Claude Sonnet 5.5 may occasionally call one while summarizing, which leaves a `compaction` block with `content: null`. This sample prompt rules that out explicitly:

```text
Summarize the transcript inside <summary></summary> tags. Include relevant information in the summary for continuing the task in the next context window. Do not call any tools while writing this summary; respond with text only.
```

The prompt cannot be used with message threads, since they don't accept `instructions`.